**Q: I assumed Tines was just another simple no-code tool that falls over once a security process has lots of steps. Isn't that the price of being easy to use?**

Anthropic's Tines case study argues otherwise. It describes that trade-off as the problem with traditional automation tools: security and IT teams must choose between powerful platforms that require engineering expertise and simple tools that can't handle complex, multi-step security operations. According to the case study, Tines, a workflow orchestration and automation platform that uses Claude in Amazon Bedrock, eliminates the trade-off by combining no- and low-code simplicity with enterprise-grade power, security and flexibility. The claim is that teams get ease of use and the ability to handle complex operations in the same product.